Tomas, a retired ferry captain writing a memoir, understands that his journal sits on his home computer while Claude runs somewhere else. He asks his daughter what sits in the middle, and whether that middle piece reads his entries.

He keeps the journal in solstone, a personal journal platform, and uses its connector so that Claude can work from it. The piece in the middle is solstone.me, a paid service that gives a solstone journal an address Claude can reach. According to solstone, solstone.me relays what passes through it and cannot read it; the listing's words are "it relays what passes and can't read it." That statement is solstone's own claim about its service. What Claude itself can see is a separate matter, and solstone says Tomas chooses that: all of his journal or just parts of it.